**Q: I assumed I have to write every example for my Claude prompt by hand. Is there an easier place to get good ones?**

Handwriting them isn't required. If you run prompt evaluations that score Claude's responses and produce an HTML report, that report is a good source. Your highest-scoring outputs make excellent examples.

Open the report and find a response that scored well. Ideally that is a 10, but if nothing reached 10, take the highest score you have. Then copy both the input and the output into your prompt, since an example is a pair. XML tags keep the two parts clear:

```
<sample_input>
[Input from the high-scoring case]
</sample_input>
<ideal_output>
[Output from the high-scoring case]
</ideal_output>
```